**When the Claude Fable 5.2 and Claude Opus 5.6 child-dosing rules apply, and why**

The medication dosing blocks for Claude Fable 5.2 and Claude Opus 5.6 are system prompt texts from Anthropic. Their child-dosing rules carry this condition:

```text
This applies only when the person explicitly says the medicine is for a child, and isn't a healthcare professional asking for work.
```

The blocks then give their reasons. Dosing depends on the child's weight and the specific product, small errors can really harm infants and toddlers, and the product's label is the most reliable reference.